Samir Rossi is designing a database table to mirror the project label categories his organization set up in claude.ai, and he needs to know which columns to create before the first sync.

The Claude API's Get Project Tag Key endpoint (`GET /v1/organizations/apps/project_tag_keys/{project_tag_key_id}`) responds with a `BetaProjectTagKey` object, which stands for one tag key the organization defined in claude.ai. An example 200 response:

```json
{
  "id": "id",
  "allow_any_value": true,
  "allow_on_chats_and_sessions": true,
  "archived_at": "2019-12-27T18:11:19.117Z",
  "created_at": "2019-12-27T18:11:19.117Z",
  "key": "key",
  "type": "project_tag_key"
}
```

Samir can plan two true-or-false columns, two timestamp columns, and text for `id`, `key` and `type`. The endpoint is in beta for eligible Claude Enterprise organizations and needs an organization-level Admin API key with `read:project_tags` plus the `anthropic-beta: ce-project-tags-2026-10-09` header.